`CLAUDE.md` files in a project's repositories are read by each cloud thread in Claude Code Projects (public beta) when the thread starts. That makes a repository's `CLAUDE.md` the right home for rules about that one repository, such as its build commands. Notes about the project as a whole go elsewhere, in project memory, the files in which Claude keeps requirements, decisions, and pitfalls for the project.